**Two setups, one way to confirm them**

An insurance brokerage runs two internal tools for Claude Enterprise, each an MCP server behind an MCP tunnel. For the claims tool, an Owner entered the sign-in URLs in the connector's **Tunnel OAuth configuration** setting. For the quoting tool, a developer published split metadata, editing the authorization server's and the MCP server's metadata documents to send Claude to tunnel hostnames. The developer now asks whether each arrangement needs its own kind of test.

Both are verified the same way. On a device that can reach the authorization endpoint, the developer opens their own connector settings in claude.ai and connects the connector. After sign-in and approval of access, it should show as connected. The developer does this once for the claims connector and once for the quoting connector.